**Q: I'm new to the Anthropic Terraform provider. How do I tell my agent which tools from an MCP server it gets, and how they behave?**

Add an `mcp_toolset` entry to the `tools` list of your `anthropic_beta_agent` resource, which manages a Claude Managed Agents agent. One entry configures the tools of one MCP server through three optional attributes. `mcp_server_name` names the server. `default_config` holds the default configuration for all tools from that server. `configs` is a list of per-tool configuration overrides for individual tools that need different settings.

```terraform
tools = [{
  mcp_toolset = {
    mcp_server_name = "example-server"
    default_config  = { enabled = true }
    configs         = [{ name = "example_tool", enabled = false }]
  }
}]
```

The provider is in public beta, so breaking changes may require updates to this configuration.